When Claude's features are unavailable in Claude Academy on a Team or Enterprise account, two actions are worth taking. Someone who belongs to several organizations should confirm that the sign-in is for the intended one. The user can also ask an owner of the organization to enable the setting. These are the responses to the notice that reads "Claude in Academy is off for your organization."